The computing environment for Claude's computer use tool is a sandbox in which Claude can safely interact with applications and the web, and computer use requires one. It has five parts. A virtual display renders the desktop, a desktop environment provides the graphical interface, and applications give Claude programs to work with. Tool implementations turn Claude's requests into real operations. An agent loop carries actions to the environment and results back to Claude.